An architecture studio keeps its master drawing templates in one shared folder. Office manager Ingrid wants Claude to consult them without changing them, and so far staff have copied the templates elsewhere before every task.

Claude Desktop v1.26832.0 (2026-08-06) added a managed configuration subfield that replaces the copying: `allowedWorkspaceFolders[].mode`, an enum set on an individual entry of the `allowedWorkspaceFolders` list. Ingrid's administrator sets `mode` to `ro` on the entry for the templates folder, which makes that folder read-only in Cowork.

The protection is narrower in Code sessions. There, Code enforces the setting for file tools only, so `ro` is not a full read-only guarantee in Code. Ingrid's designers work in Cowork and get a read-only folder, while she tells the studio's one developer, who uses Code, about the limit.